Before agreeing to any change in a workbook, the user should look at the number that Claude has questioned. Getting there takes a click: selecting a flagged reference like Assumptions!C7 sends Excel to that cell. This behavior belongs to the sidebar of Claude for Excel, the add-in where cell edits are made when a financial model is updated after an earnings report.